To avoid typos, a payroll-question bot never uses raw strings for models; its code refers to the names that the installed Claude SDK defines. The lockfile hasn't changed in months, and the build fails when the developer tries to reference Claude Opus 5.6 that way.

The constant for Claude Opus 5.6 comes with the latest version of the SDK, so the dependency has to be updated. Before bumping it, the developer should compare version numbers. If the latest release is a new major version of the SDK, the update brings a second task: migrating to API version `2026-10-21`. If the update stays within the current major version, that condition doesn't apply. The model ID on the Claude API is `claude-opus-5-6`, a fixed ID with no date suffix and no separate alias.